**Timeline: eSentire Before, During, and After Agentic Investigations**

The stages below follow the eSentire customer case study on claude.com. eSentire provides managed detection and response through its Atlas platform.

**The starting problem.** AI-powered attacks run at thousands of requests per second, a pace that no human security operations center (SOC) team can match. eSentire had to investigate live threats across thousands of heterogeneous customer environments and reason about attacker intent with incomplete information. It wanted a senior analyst's depth applied to every signal, including those not flagged as critical. CPTO Dustin Hillard later described the constraint this way: "Before agentic investigations, we had to choose between depth and speed."

**The build.** Atlas runs a multi-agent architecture modeled on a senior SOC analyst's workflow, using Claude Opus 4.6 on Amazon Bedrock through the Agent SDK. Sub-agents work together on each case and follow a structured analytical workflow that a senior analyst would need hours to reproduce manually. Hillard said the requirement went beyond benchmarks, which measure whether a model can solve a known problem in a controlled environment. eSentire needed unknown problems solved in live customer environments thousands of times a day, and he said Opus 4.6 is meeting that challenge.

**After deployment.** Confirmed attacks detected per customer rose 41%, while overall alert volume dropped 11%.

**What comes next.** At the time of the case study, eSentire was expanding Atlas to ingest and respond across any security technology a customer runs, whatever the vendor stack. Hillard stated the aim: "We're building a platform where every security signal, regardless of vendor, gets the same depth of analysis and quality of outcome."